**The `reach` field**

`reach` is a field in the Claude Enterprise Plugins API that sums up, in a single value, how far a plugin version reaches on members' machines and beyond.

| Value | Meaning |
| --- | --- |
| `remote` | Declares an MCP server, a CLI, or something counted as one, regardless of what else it declares. |
| `privileged` | Not `remote`, but meets at least one privileged condition (such as declaring a hook), or the server could not rule one out. |
| `contained` | Neither of the others. Typically only skills, commands, and agents, with no file meeting a privileged condition. |